What holds the EFS setting depends on where Claude is served. EFS stands for Enterprise Frontier Safeguards. Instructions for Claude Platform speak of a workspace with EFS on. A company serving Claude to end customers through Amazon Bedrock instead enrolls something else, with this AWS CLI command:

```bash
aws bedrock put-trusted-access-program-project-enrollment \
  --program-identifier anthropic-efs \
  --project-identifier "$PROJECT_ID" \
  --opt-in enabled \
  --region us-east-1
```

The thing enrolled, which fills the workspace's role on Bedrock, is the end customer's project.